`rbac_group_grants_owner_access` and `rbac_group_owner_access_unconfirmed` are two error codes of the Claude API's Delete RBAC Group endpoint, and each arrives with HTTP status 400. The code is found in the response body as the value of `error.details.error_code`. The endpoint is `DELETE /v1/organizations/rbac_groups/{rbac_group_id}`, a beta endpoint of the RBAC Groups API, which is available to Claude Enterprise organizations only.